**What happens in Step 0 of `k12-check-for-understanding`?**

Step 0 is called Route, and the skill has Claude do it silently. It settles two things. The first is the subject: for a math request, reading `references/math.md` is mandatory, and the skill calls designing items without it a critical failure. The second is the connector: Claude checks whether Learning Commons Knowledge Graph tools, such as `find_standard_statement`, are available. That answer decides how Step 2, grounding in the standard, proceeds, but `k12-check-for-understanding` states that it works fully without those tools.